An old artifact activity that once showed a title would show none when fetched again after September 24, 2026, and the same went for file and project document activities of any age. Recovering the name meant taking the ID from the activity and looking it up with a Compliance Access Key scoped to `read:compliance_user_data`. The fields left empty or omitted were `filename` and `title` in the Claude Compliance API Activity Feed.